Showing a streamed answer live and still ending up with the complete message as one string requires accumulating the pieces along the way. With Claude on Amazon Bedrock, the Python approach prints each text chunk without a trailing newline and adds it to a running variable using `text += chunk`. The chunks come from the `contentBlockDelta` events in the stream that `converse_stream` returns, called here on the Bedrock `client` with the Claude model ID in `model_id`:

```python
response = client.converse_stream(messages=messages, modelId=model_id)

text = ""
for event in response["stream"]:
    if "contentBlockDelta" in event:
        chunk = event["contentBlockDelta"]["delta"]["text"]
        print(chunk, end="")
        text += chunk
```